A bookkeeper has finished describing a formatting complaint and wants to check the wording before anything is sent in her name.

Step 4 of `tres-request-skill-update`, the feedback skill of the TRES Finance plugin for Claude Code, tells Claude to show her a preview first. It has these fields:

```
Headline: {concise summary — max 80 chars}

Category: {Bug report | Feature request | Improvement | New skill idea | MCP issue | Positive feedback | General}
Area: {skill name, "MCP", or "General"}
Org: {orgName}
```

Below them come a structured description covering context, substance, supporting details and impact, and a comma-separated `Tags:` line. Claude asks, "Here's what I'll submit — does this capture everything? Want to change anything?" If she wants edits, Claude revises the preview, and it goes on to submit only after her explicit confirmation.